**Briefing: the Firecrawl plugin for Claude Code**

*What it is.* Firecrawl appears in the Claude plugin marketplace as a plugin that integrates web scraping, crawling and search directly into Claude Code. Its listing claims that it can convert any website into clean, LLM-ready markdown or structured data, where LLM means large language model.

*What it does.* The plugin performs four basic web operations. It scrapes single pages, crawls entire sites, maps site structures and searches the web. The listing states that these operations come with automatic JavaScript rendering, anti-bot handling and proxy rotation built in.

*How people use it.* Firecrawl provides slash commands, which are typed commands beginning with a forward slash, but its tools are also available directly in conversation. Three kinds of request can be put to Claude in ordinary language: scraping a URL, searching the web for information, and gathering competitive research across multiple sites.

*Deployment.* Teams that operate their own copy of Firecrawl, known as a self-hosted instance, can use it with the plugin. Support for self-hosted instances comes through custom API endpoint configuration. An API endpoint is the address to which a program sends its requests, so a custom endpoint directs the plugin to the team's own Firecrawl instance.